**Q: So I ran `@Claude !fast` in a Slack thread that was on Sonnet, finished the urgent bit, then sent `@Claude !fast off`. Are we back on Sonnet now? How would I even tell?**

You're still on Opus. In Claude Tag, fast mode runs on Opus models, so turning it on moved your thread's session from Sonnet to the newest Opus model you can use. Sending `!fast off` restores standard speed, but the session remains on that Opus model.

To return to the earlier model, ask Claude to switch models. As for telling which one is active, look at the footer of any Claude reply: it names the model the session is on.